Claude Sonnet has four current models on the Claude API. Their aliases, the recommended model IDs, are `claude-sonnet-5-6` for Claude Sonnet 5.6, `claude-sonnet-5-5` for Claude Sonnet 5.5, `claude-sonnet-5` for Claude Sonnet 5 and `claude-sonnet-4-6` for Claude Sonnet 4.6. Each is Active, has a context window of 1M tokens and supports a maximum of 128K output tokens.